A mobile-game studio's crash-report summarizer, written in Python, has a conversation open when the lead asks for access to the team's Linear tickets. What does the call look like?

The Python SDK method for Claude Managed Agents (beta) is `client.beta.sessions.update`. It works when the session is `idle` and no workflow run is open. Linear connects as an MCP server and is named in two places: its address goes in `mcp_servers`, and an `mcp_toolset` entry that refers to it goes in `tools`.

```python
client.beta.sessions.update(
    session.id,
    agent={
        "tools": [
            {"type": "agent_toolset_20260401"},
            {"type": "mcp_toolset", "mcp_server_name": "linear"},
        ],
        "mcp_servers": [
            {"type": "url", "name": "linear", "url": "https://mcp.linear.app/sse"}
        ],
    },
)
```

Each array passed replaces the previous one completely, which is why `agent_toolset_20260401` is listed alongside the new entry. Any other tool or server that the session should keep must be included too.